**Q: Zoom Video SDK, Windows, C++. Passing a null user to `sendCommand` broadcasts to everyone, correct?**

Correct. In the Windows Video SDK C++ example of the Zoom plugin (Anthropic's knowledge-work-plugins repository), the first argument of `sendCommand` on the command channel picks the recipient. A null user sends the command to all participants, and an `IZoomVideoSDKUser*` sends it to that one participant. The command text is held in a `std::wstring` and passed with `c_str()`.

```cpp
// All participants
m_cmdChannel->sendCommand(nullptr, command.c_str());

// One participant
m_cmdChannel->sendCommand(user, command.c_str());
```

Here `m_cmdChannel` is the `IZoomVideoSDKCmdChannel*` member of the example's `CommandHandler` class. Its `SendToAll` method uses the first form, and its `SendToUser` method uses the second.